Each night, a thriller-fiction community generates critique notes for thousands of submitted manuscripts on `claude-fable-5-2`. To build the bulk job, the developer copied the parameters from the site's interactive Python call into requests for the Claude Batches API, and the submission was turned away.

The cause is `fallbacks`. This beta parameter tells the Claude API to re-run a declined request on a backup model within the same call, and the Batches API rejects it. It has to be removed from the batch requests. Fallbacks are opt-in, so a refused request without them simply stops with `stop_reason: "refusal"`.

A manuscript that needs a backup model can go through an ordinary Messages call, where the parameter is accepted:

```python
response = client.beta.messages.create(
    model="claude-fable-5-2",
    max_tokens=16000,
    betas=["server-side-fallback-2026-07-01"],
    fallbacks=[{"model": "claude-opus-4-8"}],
    messages=[{"role": "user", "content": "..."}],
)
```